**Fixing failed queries without copying their words**

After a test prompt fails to behave as labeled, the author of an Agent Skill should ask what broader concept the prompt stands for and revise the `description` to cover that concept. Small edits sometimes stop helping after several rounds, and at that point a different framing or sentence structure is worth trying in place of more tweaks. The shortcut to resist is lifting particular keywords out of the failed eval queries, which is overfitting.